**From skeptic to daily collaborator: one abstractor and Carta Healthcare's Lighthouse**

An abstractor is a trained specialist who finds the answers that clinical registries need in medical records. Anthropic's case study of Carta Healthcare follows one experienced abstractor at a large multi-entity health system, where manually abstracting NSQIP cases was a constant strain.

**Before Lighthouse.** She was clinically sharp, quite skeptical of AI, and worried that it would not meet her expectations. The case study explains elsewhere why traditional automation of this work often falls short. Clinical documentation is messy, inconsistent and scattered over multiple systems and formats, and the right answer may depend on interpretation, on reconciling conflicting notes and on grasping clinical intent.

**Working with Carta.** She saw potential in Lighthouse, Carta's Claude-powered abstraction platform. She met the product team, gave detailed feedback and worked closely with engineering to refine it. Lighthouse lets clinical experts improve it directly, since it is built around Claude's natural-language understanding. An issue spotted by an abstractor leads the team to adjust a prompt rather than rewrite code, and the adjustment can be tested in production the same day, keeping clinical experts in charge of how the system behaves.

**Today, as the case study reports it.** She trusts Lighthouse completely. On complex cases she uses it as a second set of eyes, double-checking occurrences and catching subtle details such as post-op medications. In her words, "Lighthouse doesn't replace my judgment, it enhances it."

**At Carta itself.** Andrew Crowder, Carta's Vice President of Engineering and CISO, said Claude and Lighthouse moved the company's own clinicians "from manual data hunters into high-value validators." The case study says selecting Claude as the core LLM fundamentally changed Carta's business model. Carta reports that it retains 100% of its customers and that 90% expand their engagement over time.